**Okay, so I've got a memory store set up through the Claude API beta. Where do the actual memories go, and how do I see what's in there?**

Memories are nested under their memory store, so the path begins with the store's identifier and ends in `/memories`. The Claude API beta reference gives two operations on that path:

```
POST /anthropic/v1/memory_stores/{memory_store_id}/memories
GET /anthropic/v1/memory_stores/{memory_store_id}/memories
```

POST is Create a Memory, and GET is List Memories. Put your store's identifier in place of `{memory_store_id}` for either call. The path is identical for both, and only the HTTP method distinguishes creating a memory from listing memories.